**Deleted a credential from a Managed Agents vault last week. Listing with `include_archived=true` doesn't show it. Where'd it go?**

It is gone. In Claude Managed Agents (beta), deleting a vault or a credential is a hard delete, and the record is not retained. The `include_archived=true` parameter only brings back records that were archived.

When you want an audit trail, archive rather than delete:

```
POST /v1/vaults/{id}/archive
POST /v1/vaults/{id}/credentials/{cred_id}/archive
```

The first request archives a whole vault, meaning one end user's collection of credentials: it purges the secrets and retains the records for auditing. The second archives one credential, purging its secret payload while its key (`mcp_server_url` or `secret_name`) remains visible. Reserve deletion for records you have no need to look up later.